# Worked example: replacing a credential and a target in a Claude Tag bundle

An administrator's Rust tool has to swap one credential and one target on an existing Claude Tag bundle. It uses the beta organization resources in the Anthropic Rust SDK. Each `params` value below is the struct named in its comment.

The tool first takes inventory. Listing credentials sends `GET /v1/organizations/claude_tag/bundles/{bundle_id}/credentials` and returns `Page<BetaClaudeTagBundleCredential>`. Listing targets sends `GET /v1/organizations/claude_tag/bundles/{bundle_id}/targets` and returns `Page<BetaClaudeTagBundleTarget>`.

```rust
// params: CredentialListParams
client.beta().organization().claude_tag().bundles().credentials().list(params).await
```

```rust
// params: TargetListParams
client.beta().organization().claude_tag().bundles().targets().list(params).await
```

Next it adds the replacements with a `POST` to each collection path. `credentials().create(CredentialCreateParams)` returns a `BetaClaudeTagBundleCredential`, and `targets().create(TargetCreateParams)` returns a `BetaClaudeTagBundleTarget`.

Before removing anything, the tool reads the old items by ID. `credentials().retrieve(CredentialRetrieveParams)` sends `GET /v1/organizations/claude_tag/bundles/{bundle_id}/credentials/{credential_id}` and returns `BetaClaudeTagBundleCredential`. `targets().retrieve(TargetRetrieveParams)` sends `GET /v1/organizations/claude_tag/bundles/{bundle_id}/targets/{target_id}` and returns `BetaClaudeTagBundleTarget`.

Finally it sends `DELETE` to those two item paths.

```rust
// params: CredentialDeleteParams; returns BetaClaudeTagDeletedBundleCredential
client.beta().organization().claude_tag().bundles().credentials().delete(params).await
```

```rust
// params: TargetDeleteParams; returns BetaClaudeTagDeletedBundleTarget
client.beta().organization().claude_tag().bundles().targets().delete(params).await
```

For the credential there was another route. `credentials().update(CredentialUpdateParams)` sends `POST` to the `{credential_id}` path and returns `BetaClaudeTagBundleCredential`. The target had no such option, because `targets()` has no `update` method.